**Q: If I turn on 30-day retention in our default workspace in the Claude Console, does that only affect my own API traffic?**

No, it can reach further. Some apps let people sign in with a Claude Console account and never pick a workspace, and requests from those people fall back to your organization's default workspace. Once 30-day retention is on for the default workspace, it covers those fallback requests as well.

If your organization has legacy zero data retention (Legacy ZDR) and you need 30-day retention to use a Covered Model (a model that requires it unless you qualify otherwise), enable the setting on some other workspace. The fallback requests then avoid retention, and the workspaces you left alone keep Legacy ZDR.